**One response has my `tool_use` block plus a `server_tool_use` block with no result. How should I reply?**

*First time I've seen both kinds in a single Claude API turn.*

Run your client tool, then send a user message made up of `tool_result` blocks and nothing else, with the same `tools` array. A server tool is one that runs on the API side, and a `server_tool_use` block without a result block means that call hasn't completed yet.

Leave out the trailing text that you might add in a turn with only client tools. Here, text after the results ends the turn early. For a server tool that Claude called directly, the request then fails with a 400 error naming the unresolved server tool. With a results-only reply, the API runs that directly called tool, and the next response starts with its result block.